Vertiso Memory's listing in the Claude marketplace makes several statements about data. It says "Your data is yours" and "We do not train AI models on your content." Memories are sent to third-party LLM (large language model) providers solely for retrieval and synthesis, under those providers' standard no-training API terms. The listing adds that memories are deletable upon request.